Requests to Claude Haiku 5.5, Claude Sonnet 5.5, Claude Sonnet 5.6, Claude Opus 5, Claude Opus 5.5, Claude Opus 5.6, and the Claude Fable and Claude Mythos models share one account-related behavior. When the conversation history contains a thinking block (earlier-turn reasoning) from another account that has lost good standing, the Claude API can drop that block, and the model replies without it rather than failing the request. Those models make up the scope of the good-standing rule for thinking blocks.